**A teammate's Java app calls Claude successfully with no API key anywhere in the code or environment. On my laptop the same code gets a 401. How?**

A 401 is what the Claude API returns when the Anthropic Java SDK client has no credential. Your teammate's client is probably finding one from somewhere other than the key settings. `fromEnv()` can pick up a credential from a CLI sign-in or from Workload Identity Federation, so an explicit `apiKey` or `authToken` is optional:

```java
AnthropicClient client = AnthropicOkHttpClient.fromEnv();
```

Some credential is still required on your machine. Sign in with the CLI, set up Workload Identity Federation, or provide one yourself, for example by setting the `ANTHROPIC_API_KEY` environment variable to a Developer API key.